**I've shipped plenty of React Native apps from one codebase, so I assumed I could use a single set of Zoom Meeting SDK settings and feature flags for both Android and iOS in our field support app. Is that safe?**

Not according to the partner-built Zoom plugin in Anthropic's knowledge-work-plugins repository. The support/field workforce scenario in its React Native Meeting SDK reference states that "Android/iOS parity is not guaranteed." It handles this in two ways. Per-platform settings are tuned independently, so Android and iOS each get their own tuning. Runtime fallback handling is also added for unsupported feature flags, so the app has a fallback when a flag turns out to be unsupported.